**Missing cloud environments and Remote Control in the Claude desktop app**

If the Claude desktop app's environment selector lists no Anthropic-hosted cloud environments and you can't use Remote Control (pairing a live session with your claude.ai account), check whether the app is routed through an LLM gateway. Both limits are expected behavior whenever the app sends traffic through an organization's proxy to the model provider. The setting behind them is the gateway configuration, held in the app's third-party inference configuration, and the limits apply while it is active.